The Code with Claude Code of Conduct for the 2026 conference requires anyone asked to stop harassing behavior or another violation to do so immediately. When a participant behaves unacceptably, organizers may take any action they deem appropriate, up to and including a formal warning, removal from the conference without refund, or notifying and engaging local law enforcement. Anthropic reserves the right to remove any attendee, without refund, for violating either the Code of Conduct or the Conference Terms & Conditions.